An account manager must send a customer the findings on a defect. The internal report names a supplier and lists costs. It also shows that the same problem happened before, and he would like that line dropped.

Gate 2 of the `inspection-to-capa` skill in Claude for Manufacturing comes after step 7, when the customer pack is produced. Nothing customer-facing leaves without review of the redaction diff, which shows what the redaction pass changed. It is a reviewable diff and never a silent filter.

The internal 8D report carries cost data, other customers' names, supplier identity and internal process detail, and the customer version must not. The supplier name and costs therefore come out. The earlier occurrence does not: a recurrence stays in, because removing it is misrepresentation, not redaction.